Thirty latent dimensions, an encoder/decoder depth of two, and a negative binomial gene likelihood are the settings that Anthropic's bio-research plugin uses for scVI integration in `scrna_integration.md`, under its scvi-tools skill. They are passed as `n_latent=30`, `n_layers=2` and `gene_likelihood="nb"`, with "zinb" as the other likelihood option. Registration of the data, including its `counts` layer and `batch` key, comes before model creation. Both steps go through `scvi.model.SCVI`:

```python
scvi.model.SCVI.setup_anndata(adata, layer="counts", batch_key="batch")
model = scvi.model.SCVI(adata, n_latent=30, n_layers=2, gene_likelihood="nb")
```